**Pull request description: adopt role-specific message types (`anthropic` 2.0.0)**

*Why.* The Anthropic SDKs for Claude API version `2026-10-21` give each role its own type: `UserMessageParam`, `AssistantMessageParam` and `SystemMessageParam`, with `BetaUserMessageParam`, `BetaAssistantMessageParam` and `BetaSystemMessageParam` replacing the single shape of `BetaMessageParam`. In Python, `anthropic.types.MessageParam` went from one `TypedDict` in v1 to a union in v2. The split leaves the fields and values of our requests as they were.

*Changed, because it crashed.* Calling the union raises a `TypeError`, so the greeting seed is now a dict:

```python
# was: seed = MessageParam(role="user", content="Hello")
seed: MessageParam = {"role": "user", "content": "Hello"}
```

`QueuedPrompt` subclassed `MessageParam`, which also raises a `TypeError` (as does subclassing `BetaMessageParam`). It only ever holds user messages:

```python
class QueuedPrompt(UserMessageParam):
    queue_id: str
```

*Changed, because the type checker failed.* `row_to_message` returned `{"role": role, "content": text}`. It ran correctly, but a dict whose `role` can be either value matches no member of the union:

```python
def row_to_message(role: Literal["user", "assistant"], text: str) -> MessageParam:
    if role == "user":
        return {"role": "user", "content": text}
    return {"role": "assistant", "content": text}
```

*Deliberately untouched.* Dict literals such as `{"role": "user", "content": "Hello"}` need no edit, and annotations like `list[MessageParam]` or `list[BetaMessageParam]` remain valid. Our web client, on TypeScript SDK v1, also keeps its `{ role: "user", content: "Hello, Claude" }` literals.